"Do I need to scan my textbook chapter first, or put together a sample data file?" A nurse taking an evening statistics course had been putting off asking Claude for help with regression because she assumed that she had to prepare materials.

She has nothing to prepare. Getting Claude on Claude.ai to build an interactive canvas for learning a formula, such as an empty scatter plot with draggable points, requires no files and no uploads. The wording of the prompt does the work. She can open a chat, say that she can do the formula but doesn't get it, and use phrases such as "mess with," "watch what happens" and "feel why." That language gets her a blank canvas to fill rather than a pre-loaded demonstration to watch, and she supplies the data herself by clicking to place points.